**Q: Am I right that a "proactive loop" in Claude Code is one where nobody is sitting there prompting it?**

Yes. The Claude Code team defines a proactive loop as one triggered by an event or schedule, with no human in real time. Stopping works at two levels: each task exits when its goal is met, while the routine itself runs until you turn it off. The team's June 2026 loops article recommends proactive loops for recurring streams of well-defined work, such as bug reports, issue triage, migrations and dependency upgrades. For managing usage, the team suggests routing routines to smaller, faster models and using the most capable model for judgment calls.